A retailer generates product descriptions with Claude Opus 4.5 on Microsoft Foundry. Its production Azure subscription calls the model every day. A developer plans to open a new subscription for a seasonal store in early February 2027 and reuse the same model there.

On Microsoft Foundry, the retirement date for Claude Opus 4.5 depends on each subscription's history. An Azure subscription that sent requests to the model before January 22, 2027 keeps it until February 22, 2027. For other subscriptions, Claude Opus 4.5 retires on January 22, 2027.

The production subscription qualifies for the February 22 date. The new one will have sent nothing before January 22, so its requests to Claude Opus 4.5 would fail from the start. The seasonal store should be planned around a recommended replacement, `claude-opus-5-6` or `claude-opus-5-5`, and production needs to migrate before February 22, 2027.